A design system is what gives Claude your brand's colors and type to use when it makes designs and slide decks in Claude Desktop for Claude for Government. You add the design system on your computer. It works with Design and Slides, the beta feature for creating designs and decks, which requires Claude Desktop 6.6395.0 or later and is off until administrators turn it on.